# How to turn on Enterprise Frontier Safeguards in an existing workspace

This procedure is for platforms that offer Enterprise Frontier Safeguards (EFS) to their customers on Claude Platform.

**First, confirm that the workspace qualifies.** The steps work for any existing workspace apart from three cases. The Default Workspace is excluded. A workspace on Legacy zero data retention (Legacy ZDR) can't have EFS turned on, so you create a new workspace. A workspace linked to one customer has its own rules for linked workspaces.

**Step 1: Check what changes.** Review what turning on EFS changes. For a workspace with live traffic, also review when Access Transparency, the Compliance API record of access to your data by Anthropic personnel, turns on.

**Step 2: Prepare the traffic.** If the workspace carries traffic, get its customers' user profiles approved and send their IDs with requests. Move any other traffic out. After EFS is on, Anthropic can refuse requests that lack an approved ID.

**Step 3: Turn on EFS.** Choose one route.

*Claude Console:* Open the workspace's **Data retention** page. Select **Enterprise Frontier Safeguards**, pick your bucket for both storage settings, pick your key if you use one, and save. If the page asks about your end users, answer as you would when creating an EFS workspace.

*Admin API:* Send one request that both attaches the bucket and turns off Anthropic Human Review. Give the same bucket in both storage fields:

| Language | First field | Second field |
| --- | --- | --- |
| Default | `safeguards_storage` | `transcripts_storage` |
| Java, PHP | `safeguardsStorage` | `transcriptsStorage` |
| C#, Go | `SafeguardsStorage` | `TranscriptsStorage` |